**`CLAUDE_CODE_RETRY_WATCHDOG` in Claude Code**

`CLAUDE_CODE_RETRY_WATCHDOG` is an environment variable for unattended Claude Code sessions. With the value `1`, Claude Code keeps retrying `429` and `529` capacity errors even after passing the limit in `CLAUDE_CODE_MAX_RETRIES`. The retrying is not unconditional, since spend limits and exhausted usage credits can end it. The variable requires Claude Code v2.1.186 or later.

```bash
export CLAUDE_CODE_RETRY_WATCHDOG=1
claude
```